**Comparison: paired and unpaired tools in the PagerDuty connector for Claude**

PagerDuty's connector in the Claude marketplace, which can be added to Claude, is described on its listing as the official PagerDuty-hosted MCP (Model Context Protocol) for managing incidents, services and on-call schedules. Eighteen tools are listed for it. Every tool name joins a verb, `browse` or `manage`, to an area of PagerDuty, and the areas fall into two groups depending on whether both verbs are present.

| Area | Browse tool | Manage tool |
|---|---|---|
| Incidents | `browse_incidents` | `manage_incidents` |
| Services | `browse_services` | `manage_services` |
| Schedules | `browse_schedules` | `manage_schedules` |
| Teams | `browse_teams` | `manage_teams` |
| Event orchestrations | `browse_event_orchestrations` | `manage_event_orchestrations` |
| Alert grouping | `browse_alert_grouping` | `manage_alert_grouping` |
| Status pages | `browse_status_pages` | `manage_status_pages` |
| Escalation policies | `browse_escalation_policies` | None listed |
| Users | `browse_users` | None listed |
| Change events | `browse_change_events` | None listed |
| Activity | `browse_activity` | None listed |

The first seven rows are the paired group, where each browse tool has a manage counterpart. The last four rows form the unpaired group: escalation policies, users, change events and activity each have a browse tool alone. Counted by verb, the connector has eleven browse tools and seven manage tools.

Two neighboring-sounding areas land in different groups. Teams have both a browse and a manage tool, while users have only `browse_users`. Likewise, event orchestrations are paired, while change events have only `browse_change_events`.